Is it worth keeping a cheaper or older model in the rotation if it cannot read the reasoning already in the conversation? On the Claude API with preserved thinking, that is a choice the developer makes. Pinning to the producing model keeps the reasoning in use; continuing to route means the older model's turns go without it. Under either choice, each model should get the same `messages` array, minus `role: "system"` messages where a model rejects them. This is the recommended response to `model_binding_mismatch`, the model-check result for unreadable `thinking` blocks.